**Q: I review student proposals. What does the bio-research plugin say a properly constrained project looks like?**

The Parameter Fixation Strategy skill in Anthropic's bio-research plugin describes a well-constrained research project by four features. It has one clear fixed parameter with a good rationale, a parameter being a defining choice such as the system, question, tool or application. Multiple paths exist within that constraint. The scientist is energized by the focused challenge. And if one approach fails, alternatives exist.

The skill contrasts this state with over-constrained projects, which have too many fixed parameters, and under-constrained ones, which have too few or only vague ones.